# Design note: `anthropic-beta` values that an LLM gateway should expect from Claude Desktop on 3P

This note is for teams building or choosing an LLM gateway for Claude Desktop third-party (3P) deployments. It covers MCP tool search, which loads MCP tool schemas on demand, and related header values.

**Header values**

| Value | When sessions send it |
|---|---|
| `tool-search-tool-2025-10-19` | Whenever MCP tool search is on |
| `per-turn-control-2026-07-01` | Claude Desktop 19.28495.1 or later, on newer models such as Claude Sonnet 5.5, unless `toolSearchEnabled` is `false` |
| `thinking-token-count-2026-05-13` | Can be sent by those same sessions in Claude Desktop 20.24353.0 or later |
| `thinking-display-updates-2026-08-18` | Can be sent by those same sessions in Claude Desktop 20.24353.0 or later |

**Beyond the header.** Tool search also adds deferred tool loading and `tool_reference` content blocks, so accepting the header value alone doesn't cover the request shape. Two gateways that forward both `anthropic-beta` headers and `tool_reference` blocks are Cloudflare AI Gateway and LiteLLM in passthrough mode.

**Scope.** On most gateway deployments, Claude Desktop switches off the rest of Claude Code's experimental beta features. The exceptions are the per-turn control and thinking values above and the provider's Auto mode review.

**Status codes.** If the gateway or provider must refuse the per-turn control value or a thinking value, HTTP 400 or 422 lets the session resend without it. Claude Desktop 19.39161.0 or later also resends after an HTTP 403 whose error message names the value. Any other refusal breaks each message on those models until `toolSearchEnabled` is set to `false` and users quit and reopen Claude Desktop.